**Outcome iteration limits in Claude Managed Agents: default and ceiling?**

The default is 3 and the ceiling is 20. Both apply to `max_iterations`, an optional field on the `user.define_outcome` event, which starts a session where the harness grades each iteration against your rubric and the agent revises.

Leave the field out and you get 3. To allow more rounds, set it explicitly, as in this TypeScript event:

```typescript
{
  type: "user.define_outcome",
  description: "Write a competitor-pricing report as report.md",
  rubric: { type: "text", content: "- Every claim cites a source URL" },
  max_iterations: 5,
}
```

Here the value 5 raises the limit above the default. You can go higher, but 20 is the most the field allows.